**I've never used mapping software, and I don't know any query languages. Would I have to learn a special syntax before asking MAIA something, and what would I actually get back?**

Plain language is enough. MAIA, the geospatial research engine in the Claude marketplace, takes a question about places in the United States in ordinary words, and its agent does the research. The agent then builds the result as a project, which is MAIA's unit of work and holds both a map and a table. Every answer carries a link to the full map and table inside MAIA, so you can open the complete result there after reading the reply.